**"Share & copy link" on Team and Enterprise plans**

"Share & copy link" is how a legacy artifact made in a Claude chat is shared on Team and Enterprise plans.

1. Open the artifact you want to share.
2. Click "Share."
3. Click "Share & copy link."

Sharing this way exposes more than the artifact itself. Viewers also get access to the attachments and files in the chat where it was made, so check that chat for sensitive documents before you share.